Yuki keeps a spreadsheet that lists each company Plugin with notes such as "must have" or "optional". She wants to convert it into API calls for her Claude Enterprise organization and needs to know which values the server understands.

The Set Plugin Installation Setting endpoint of the Claude Plugins API (`POST /v1/organizations/plugins/{plugin_id}/installation_settings/{target}`) takes the body parameter `installation_preference`. It is the installation setting that the target, meaning the whole organization or one RBAC Group, is to hold for the Plugin. It has four possible values: `required`, `auto_install`, `available` and `not_available`. Yuki replaces her free-text notes with these exact strings and sends a JSON body such as:

```json
{
  "installation_preference": "required"
}
```

Her calls work for organization-owned Plugins and need an Admin API key with the `write:plugins` scope. Organizations with HIPAA readiness enabled cannot use the Plugins API.